**Q: Our firm's template already has its own colors. I believe the 3-statement-model skill would keep them rather than repaint everything blue. True?**

True. The blue/grey palette in Anthropic's 3-statement-model skill (anthropics/financial-services) is only a default. If the template has its own color scheme, the skill tells Claude to follow the template, and the default also gives way when the user specifies something else.

Absent either of those, colors stay minimal. Cell fills use "3 blues + 1 grey + white", and Claude is told not to introduce greens, yellows, oranges or multiple accent colors. That restriction concerns fills: the default palette still uses a green font, `#008000`, for cross-tab links.